A freelance web developer has been given access to a client's Zoom account and asked to add shared browsing to the client's help page. She knows she needs keys of some kind but can't tell where in the account they are kept.

The get-started guide for the Zoom Cobrowse SDK, part of the Zoom plugin for Claude, gives the path in three steps:

1. In the Zoom Workplace account, go to **Advanced** > **Zoom CPaaS** > **Manage**. This opens the SDK account web portal.
2. Click **Build App**.
3. Locate the **SDK credentials** in the Cobrowse tab.

The account needs SDK Universal Credit, and a Video SDK app in Zoom Marketplace is also required, since cobrowse is a Video SDK feature. The guide tells developers to save the credentials securely, because the next step, generating JSON Web Tokens, depends on them.